# Questions about Claude Code hook output that seems to vanish

**My `Stop` hook exits 2, so why doesn't it block?**
Look at both streams. Blank stdout plus stderr containing `No such file` or `can't open`, in upper or lower case, makes Claude Code assume a missing script and treat exit 2 as a non-blocking error. `SubagentStop`, `TaskCompleted`, `TeammateIdle` and a plugin's `UserPromptSubmit` hook share this rule. Repair the script path if it is wrong. If the wording belongs to your own message, block through JSON and exit 0:

```bash
echo '{"decision": "block", "reason": "No such file: CHANGELOG.md"}'
exit 0
```

**Why is the JSON from my `StopFailure` hook ignored?**
`StopFailure` is one of the events that discard hook output, and no exit code changes that. Side-effect fields such as `terminalSequence` are the exception and do fire.

**My `PostToolUse` hook writes a warning to stderr and exits 0. Where does it go?**
Claude never receives stderr from an exit-0 hook. Exit 2 from `PostToolUse` or `PostToolUseFailure` to show Claude the warning, bearing in mind that the tool has already run. For your own reading on events such as `PreToolUse`, turn on debug logging.

**On which events does plain text on stdout reach Claude?**
When the hook exits 0, Claude Code adds it as context on `SessionStart`, `UserPromptSubmit`, `UserPromptExpansion` and `PostModelSwitch`. Stdout that failed to parse is left out. A `PreCompact` hook's stdout is used as instructions for the compaction summary.